`import_session_to_store()` replays a local on-disk session into a `SessionStore` adapter, the interface through which the Claude Agent SDK for Python stores session transcripts. The function was added in version 0.1.65 and works with any adapter. Its purpose was to enable migration from local storage to remote stores.